**Setup for the Claude Cookbook text-to-SQL notebook: what do I install and import?**

The notebook "How to make SQL queries with Claude" is written in Python and has a single install step, for the `anthropic` package. After that come two imports, a client and a model name:

```python
%pip install anthropic

import sqlite3
from anthropic import Anthropic

client = Anthropic()
MODEL_NAME = "claude-opus-5-5"
```

`sqlite3` handles the SQLite test database that the generated queries run against. `Anthropic` is the Python SDK's client class for the Claude API, and the notebook creates it with no arguments. The `MODEL_NAME` constant holds `claude-opus-5-5`, and it is passed as the `model` parameter later, when a question and the schema are sent to Claude.